**Q: Renaming a federation issuer via the Claude API gives me a 409. Why?**

The name is a duplicate. Federation issuer names must be unique within the organization, and the beta Update Federation Issuer endpoint (`POST /v1/organizations/federation_issuers/{federation_issuer_id}`) returns HTTP 409 when the `name` you send is already taken. Choose a different one. The `name` body parameter replaces the issuer's slug identifier, so it is limited to lowercase letters, digits and hyphens, with a length of 1 to 255 characters. A value like `GitHub Actions` breaks those rules with its capitals and space, while this request body has a valid format:

```json
{"name": "github-actions"}
```

The call requires an OAuth access token with the `org:admin` scope.